Arguments given to an MCP server's headers helper script in Claude Desktop on 3P show up in the app log and can be seen by other processes on the device, so they are no place for secrets. Each argument must also be non-empty and free of double quotes, percent signs and control characters. An administrator lists them in order, one string per argument, or lists nothing so that the `headersHelper` executable runs without any. The array in the `managedMcpServers` entry is `headersHelperArgs`.